"This is how every business will run" was a prediction about combining Claude's "extraordinary reasoning" with the trusted data, workflows, and governance that every enterprise runs on. The speaker described the result being delivered as "a dynamic interface that thinks, reasons, and acts." Those words belong to Salesforce's Chair and CEO, Marc Benioff, as quoted in Anthropic's case study of the company.